**Q: I've been putting off building a Claude plugin because I figured I need a full written spec first. How much detail is really required?**

Far less than a spec. A single sentence is enough to begin, for instance:

```
I need a plugin for our customer success team
```

Claude then follows up with questions about your workflow, the tools you use, your standards and how you handle edge cases, so the detail emerges through conversation. To start, select Customize > Plugins > Add > Create with Claude and describe what you want. A plugin is a group of files that can teach Claude a specific job, and plugins are available on all paid plans.